Rebuilding a thinking block from a Claude Messages API stream takes two kinds of update. The text of the block's `thinking` field comes in deltas such as `{"type": "thinking_delta", "thinking": "I need to find the GCD of 1071 and 462 using the Euclidean algorithm.\n\n1071 = 2 × 462 + 147"}`. Right before the block closes with `content_block_stop`, a value arrives that lets the API check the block's integrity. The text updates are `thinking_delta` events, and the integrity value is the `signature` in a `signature_delta` event.